A `user.define_outcome` event defines an outcome, a deliverable graded against a rubric, for a Claude Managed Agents session. Its `description` states the task, `rubric` holds the criteria as `{ type: "text", content }`, and `max_iterations` limits the number of iterations. The TypeScript SDK sends it with the beta method `client.beta.sessions.events.send`. Here `STARTER_RUBRIC` is a string of Markdown criteria.

```typescript
const STARTER_RUBRIC = `# Report rubric - starter, tune the criteria
- Output is a single \`report.md\` in /mnt/session/outputs/
- Every claim cites a source URL
`;

await client.beta.sessions.events.send(session.id, {
  events: [
    {
      type: "user.define_outcome",
      description: "Write a competitor-pricing report as report.md",
      rubric: { type: "text", content: STARTER_RUBRIC },
      max_iterations: 5,
    },
  ],
});
```